A print-shop assistant calls a custom tool that slices 3D models, and large files are slow to finish. The app currently holds the whole conversation until slicing completes.

Async tool calls on the Claude API address slow custom tools. A `tool_result` block, which answers Claude's `tool_use` request, accepts an optional `status` field. With it, the shop's code answers the call while slicing is still running and delivers the real output afterward in another `tool_result` block.

Ordering still matters. The call's first `tool_result` has to sit in the `user` message directly after the `assistant` message that contains the `tool_use` block, with nothing between them. Later blocks for the same call belong in later messages. Setting `status` is only part of the change, since async calls place further requirements on the request and on the tool loop.